**The MCP message specification**

The message specification of the Model Context Protocol (MCP) describes the JSON messages that flow between clients and servers. It separates two kinds of message: request-result pairs and notification messages. The specification also supports bidirectional communication patterns, meaning that messages travel from client to server and from server to client.